**Four calls for translated live transcription on Windows**

Transcribing an English-language Zoom meeting and translating it into Chinese takes four steps in the Zoom plugin's Windows Meeting SDK example, found in anthropics/knowledge-work-plugins. The app starts the transcription service, declares English (0) as the spoken language, picks Chinese (1) as the translation language, and turns on delivery of the original spoken-language content. After each step the `SDKError` result is checked against `SDKERR_SUCCESS`. All four methods belong to `IClosedCaptionController`, and the example groups them in `startLiveTranscription()`. With the error checks left out, the order is:

```cpp
err = g_captionController->StartLiveTranscription();
err = g_captionController->SetMeetingSpokenLanguage(0);
err = g_captionController->SetTranslationLanguage(1);
err = g_captionController->EnableReceiveSpokenLanguageContent(true);
```